**We're planning our own rollout, and I'm curious how Quantium structured theirs. What were the pieces?**

Anthropic's case study describes a four-part strategy that Quantium, a data analytics and AI consultancy, used to implement Claude. The first part was a clear vision: "every person, every day, powered by AI" was set as the standard, and leaders actively demonstrated useful AI applications. Second came practical guardrails, guidelines written to enable AI use rather than restrict it. Third was skills development, through a capability program that blended hands-on practice with educational programs and tutorials. The fourth part, use case development, encouraged each business unit to build specific AI applications to improve its core workflows and to experiment within its own domain.